**How a user's question appears in a Managed Agents event stream**

Suppose a user asks an agent "Where is my order #1234?" in a Managed Agents session. A client listening to that session's events sees the question as a JSON object like this one:

```json
{"id": "sevt_011CZkZGPp1iBcp4kaQSihUm", "content": [{"text": "Where is my order #1234?", "type": "text"}], "type": "user.message", "processed_at": "2026-03-15T10:00:00Z"}
```

The text sits inside the `content` array, and the `type` marks the event as a user message. This object is the sample 200 response of the beta Stream Events endpoint, `GET /v1/sessions/{session_id}/events/stream`.